Game masters ask a tabletop campaign builder for a region's towns and quests, and the agent makes several API requests to deliver them. Its developer cannot tell whether the token allowance applies to each request or to the whole chat.

The unit is neither. A task budget on the Claude API (beta, header `task-budgets-2026-03-13`) covers one agentic turn, also called an agentic loop: everything `claude-opus-5-6` does in response to one user message that carries no tool results. A turn can span several requests.

The next user message without tool results opens a new turn with a fresh budget. A common case is a follow-up after the budget ran out:

```json
{ "role": "user", "content": "Continue." }
```

One caveat applies today: the countdown still counts earlier turns' history while it remains in the context, so previous quests in the chat weigh on the new turn.